The clinical-trial-protocol skill's FDA protocol template, in Anthropic's anthropics/healthcare repository, asks authors in Section 10.1.3 to describe who would have access to records. It names the investigator and other study staff, the clinical monitor, funding institutions, representatives of the NIH Institute or Center (IC), the Investigational New Drug (IND) or Investigational Device Exemption (IDE) sponsor, Institutional Review Board (IRB) representatives, regulatory agencies, and representatives of the pharmaceutical company supplying the product to be tested. It also suggests considering whether monitors or auditors outside the study investigators will need access.